# Version lookup: which Claude Code release changed each connected surface

Claude Code release notes also cover the browser, Slack, the gateway and plugins. This lookup matches five needs to the October 2026 release that addressed them.

| Surface | Need | Release |
|---|---|---|
| Claude in Chrome | more time for a batch | 2.1.290 |
| Claude apps gateway | clearer log warnings | 2.1.290 |
| Mods | an install command to share | 2.1.290 |
| Mods | access to selected text | 2.1.288 |
| Claude Tag | updates from other Slack channels | 2.1.288 |

**2.1.290 (October 5, 2026).** In Claude in Chrome, a `browser_batch` call was given 90 seconds, up from 60, before being reported as timed out. The Claude apps gateway began logging a warning in the final 30 days before expiry of the certificate that it presents to the identity provider. Its warning about an upstream's failed cloud credentials or connection was extended to end with the underlying cause. For authors of mods, which are plugins that modify deeper Claude Code behavior, the built-in `plugin-authoring` skill was improved: Claude supplies the single command someone else runs to install the mod and puts it in a README's install section.

**2.1.288 (October 2, 2026).** Mods gained `$.ui.selection()`. It returns the most recently selected text in fullscreen mode, plus the transcript row when the whole selection sits inside one row. Claude Tag, which works in Slack, was improved so that Claude also follows a related thread in another channel that it only read. Updates posted there then reach the conversation that depends on them.